**Retry or proceed after the cluster upgrade**

You have upgraded GKE to 1.36.3-gke.1767000 or a later 1.36 version so that self-hosted Claude Managed Agents sandboxes can adopt Agent Sandbox `v1beta1`, and you need a verdict on continuing. No error means go on right away, while a `conversion webhook` error early on, within the first few minutes, means try again. The verdict comes from asking for sandboxes, claims, templates and warm pools at `v1beta1` in a single `kubectl get`:

```bash
kubectl -n cma get sandboxes.v1beta1.agents.x-k8s.io,sandboxclaims.v1beta1.extensions.agents.x-k8s.io,sandboxtemplates.v1beta1.extensions.agents.x-k8s.io,sandboxwarmpools.v1beta1.extensions.agents.x-k8s.io
```